**Three techniques for a prompt-only ticket classifier**

Sorting support tickets with a prompt alone calls for input that Claude can parse, output that code can parse, and consistent predictions. An XML prompt template handles the input. Asking for the answer in `<category>` tags and setting `stop_sequences=["</category>"]` handles the output. Sampling stays at its defaults because current Claude models, including Claude Haiku 5.5, accept no `temperature`, `top_p`, or `top_k`; the constrained format supplies the consistency. The Claude Cookbook classification guide combines these three techniques in one Python function named `simple_classify`, which labels insurance support tickets.